Sofia, a recruiter, linked her calendar to her own claude.ai account last month. In her team's Slack channel she asks Claude to find a free interview slot and expects the link to apply automatically, as if the channel had been given her calendar.

Claude Tag, which is Claude working inside Slack, keeps two kinds of connection apart. A Claude Tag connector that an admin applies to a channel is separate from a personal connector on someone's claude.ai account, so Sofia's setup added nothing to the channel's access.

She has two ways forward. Her personal connectors work in a one-to-one DM with Claude, so she can ask for the slot there. Claude can also use her personal connectors in a channel for her own tasks, but only after she allows it.